A graduate student is writing a seminar paper that compares how technology companies respond when a government asks about their users. She has been piecing together Anthropic's position from forum comments and isn't sure the company has anything formal.

Anthropic, the maker of Claude, does have policies for handling governmental requests for user information, and the Claude Help Center links to more information about them from its guidance on law enforcement requests. She can start from that link instead of secondhand posts. Two related points are useful for her paper. Anthropic PBC discloses account records solely in accordance with its Terms of Service and applicable law. Law enforcement agents may request records by email if they are authorized to gather evidence in connection with an official investigation.